**Briefing: what a team needs for Claude Code in Slack**

**What was released.** Anthropic announced on December 8, 2025 that tasks could be delegated to Claude Code straight from Slack. The aim was to carry context out of Slack conversations and into coding sessions.

**Status at launch.** The capability arrived in beta, as a research preview.

**Relationship to the existing app.** Anthropic already offered a Claude app for Slack, and this functionality is an expansion of it. What the launch added is a relay: Claude can pass a task from Slack to Claude Code on the web.

**Requirements.** Anthropic listed the following for getting started:

| Requirement | Detail |
|---|---|
| The Claude app | Installed in the Slack workspace via the Slack App Marketplace |
| Authentication | The user authenticates with their Claude account after the app is installed |
| Claude Code on the web | Access is required for Claude to route coding tasks |

**First use.** With the app installed and the account authenticated, the user starts mentioning @Claude for coding tasks. Installation of the Slack app does not cover everything, because Claude Code on the web is the destination of the relay. A person who has the Claude app in their workspace still needs access to Claude Code on the web before Claude can route a coding task from Slack.